**I'm moving our Claude Code Base Action workflow to Workload Identity Federation. My plan is to leave `anthropic_api_key` in the step as a backup in case federation fails. That's fine, isn't it?**

No, the key would not act as a backup. In the Claude Code Base Action (`anthropics/claude-code-base-action`), a static credential takes precedence over the federation inputs. If `anthropic_api_key` or `claude_code_oauth_token` is set alongside them, the action authenticates with the static credential and federation is not used.

The README says not to set either input together with the federation inputs. To actually get the short-lived access token that federation provides, remove both `anthropic_api_key` and `claude_code_oauth_token` from the step, keep inputs such as `anthropic_federation_rule_id`, and make sure the job has the `id-token: write` permission.